Files and GitHub repositories cannot be attached as session resources when a Claude Managed Agents session runs on a self-hosted environment. `file` and `github_repository` entries are not accepted there, which leaves a single supported type: `memory_store`, for persistent text documents (public beta). It goes into `resources[]` at session creation, the same procedure that cloud environments use. That option is absent too if the self-hosted environment is on Claude Models on Google Cloud (Anthropic managed) or Claude Platform on AWS, where memory stores are unavailable.